`stop = threading.Event()` is the shared signal that makes background work stoppable in Anthropic's Python async tool loop example for the Claude Messages API. The stand-in slow tool spends its 10 seconds inside `stop.wait(timeout=10)`, and it raises an error if the event is set:

```python
stop = threading.Event()


def run_tests(package: str) -> str:
    if stop.wait(timeout=10):
        raise RuntimeError("The test run was stopped.")
    # Real output is untrusted: escape its angle brackets.
    return f"{package}: 227 passed, 1 failed (test_login)"
```